"Can the thing that drops data into our bucket also look at it or wipe it?" asks the CTO of a veterinary-clinic scheduling company whose booking assistant runs on Claude.

With an Enterprise Frontier Safeguards (EFS) customer-held Amazon S3 bucket, Anthropic writes retained data through the ingest role, `anthropic-efs-${RoleDigest}-ingest`, where RoleDigest is the stack's 20-character naming value. Its S3 grant in the CloudFormation template has three actions:

```yaml
Action: ["s3:PutObject", "s3:AbortMultipartUpload", "s3:ListMultipartUploadParts"]
```

They apply under `slab/`, `media/`, `safeguards-data/slab/` and `safeguards-data/media/`. The role also holds `kms:GenerateDataKey` and `kms:Decrypt` on the bucket's key, usable through S3 only.

The answer for this role is no, because it has no grant to read or delete objects. That answer covers the ingest role alone. The stack has seven roles, and separate ones handle reading, maintenance and media erasure.